A grant-writing assistant on Claude Fable 5.1 pastes everything into one prompt: the developer's tone guide, the applicant's own outline, and a PDF's text forwarded by an outside party. While restructuring the harness for preserved thinking on the Claude API, where earlier content must stay unchanged for replayed `thinking` blocks to verify, the developer has to pick a place for each item. Trust decides it.

- The tone guide may go in a system message, because a file belongs there only if the developer alone controls it.
- The outline can go in a user message, since the applicant expects Claude to follow it.
- The forwarded text goes only in a `tool_result` block, because the applicant would not expect Claude to trust it.

The last rule covers stored memory as well as files, and it applies from the first version onward, so the initial copy also arrives as a `tool_result`.